**Q: I've been reading about the small-business plugin, and I think the canva-creator boutique example starts from a brief that another skill already wrote. Have I got that right?**

That's right. In the canva-creator skill's worked example, part of Anthropic's small-business plugin, the input is a brief produced by the content-strategy skill and approved by the owner. For the sample boutique, Bloom & Thread, the brief says to push linen summer dresses hard (top seller, trending +22% month over month) and hold accessories steady. It names a seasonal opportunity, the back-to-school transition with an Aug 15 pivot, and an offer: buy 2 dresses, get 1 accessory free, June 1–July 31. It also sets the channels (Instagram feed, Instagram story, Facebook feed), the cadence (3× per week, Mon/Wed/Fri, 10 AM ET) and the voice: "Warm, conversational, light humor. No corporate copy."